An engineer is writing internal notes for her team before they add a Databricks integration to Claude. She wants a complete inventory of the calls that Claude will gain, so that nobody is surprised by a name in a transcript.

The Databricks Genie connector, which exposes Genie to Claude as an analytics tool over MCP, provides five tools:

```
genie_ask
genie_poll_response
genie_get_query_result
genie_cancel_response
view_ask
```

Four of the names begin with `genie_`, and the fifth is `view_ask`. Two of them, `view_ask` and `genie_ask`, are for asking questions. `genie_poll_response` gets the responses, and `genie_get_query_result` fetches full query datasets when they are needed. `genie_cancel_response` is also on the list. Those five names are what she records in her notes.